Nothing gets built or executed when Claude checks a GitHub pull request through Code Review, available on Team and Enterprise plans. The inputs are the diff, meaning the changes that the pull request makes, and the surrounding code. Any finding that Code Review posts comes from reading those two things rather than from a build result or a run of the program.